A video streaming company's subtitle tools sit behind a certificate signed by the company's own authority. The platform engineer has that authority's certificate in hand and a cluster running the agent server, and needs to know where the file goes.

On a Kubernetes install of self-hosted Claude Managed Agents, the answer depends on the server values file. If it already sets `server.trustedCA.configMapName`, the engineer adds the certificate to the `ca.pem` of the ConfigMap it names. Otherwise, the engineer saves the certificate as `ca.pem`, sets that value to `cma-trusted-ca`, and creates the ConfigMap:

```bash
kubectl -n cma-server create configmap cma-trusted-ca --from-file=ca.pem
```

This step comes first. The subtitle service is a Model Context Protocol (MCP) server, which gives agents tools, so the engineer then adds its host to `mcp.allowed_hostnames` and applies that change.